**Claude for Education accounts: what they are and who manages them**

Anthropic divides its products into commercial and consumer offerings. Claude Free, Pro and Max are consumer products, and that remains true when an account on one of those plans uses Claude Code. Claude for Work and the Anthropic API are commercial products. Claude for Education belongs to the commercial group: each user's account is associated with the Claude for Education partnership held by that user's university.

Because the account is tied to the university's partnership, its management sits with the university. The university's organization designates a Primary Owner, and this role manages the Claude for Education account together with all the data associated with it. A student or staff member who wants to know who is in charge of their account data should look to that Primary Owner.

The same structure determines which contract applies. Use of a Claude for Education plan account is governed by the agreement between Anthropic and the university. A user who wants the details of that agreement should ask their Claude for Education administrator.

Users are told about these arrangements at the start. The details of who can access and control the data in a Claude for Education account are shared with the user when the account is set up.